To receive webhooks in a Mercado Pago integration, a developer working in Claude Code can start from a scaffold, or starter code, for a receiver that is validated by HMAC, a hash-based message authentication code. Diagnostics are offered alongside that scaffold. The marketplace listing for the Mercado Pago plugin sums up the pair as an "HMAC-validated receiver scaffold and diagnostics" and assigns both to the skill called `mp-webhooks`.